The Appendix in S&P Global's earnings-preview-beta report template is the last section of the report, placed after all figures. It must open with this disclaimer:

```html
<div class="ai-disclaimer">Analysis is AI-generated — please confirm all outputs</div>
```

Its table has four columns, Ref # | Fact | Value | Source & Derivation, and one row for each unique claim in the report, numeric or non-numeric. Rows fall into six groups: Quarterly Financials, Valuation, Transcript Claims, Estimates & Consensus, News & Analyst Commentary, and Stock Performance.